# How a Claude Code skill file is organized

A skill in Claude Code is a `SKILL.md` file that adds instructions to Claude's toolkit. The file has two parts. At the top sits YAML frontmatter, a block of settings enclosed between two `---` markers, which configures the skill. Everything after the closing `---` is Markdown, and that Markdown holds the instructions Claude follows.

```yaml
---
name: my-skill
description: What this skill does
---

Your skill instructions here...
```

Any instructions can go in the Markdown part. Deciding how the skill will be invoked makes it easier to choose what belongs there, and that question sorts skill content into two types.

**Reference content** is knowledge that Claude applies to the work in progress. Conventions, patterns, style guides and domain knowledge all fall in this group. Reference content runs inline, which lets Claude use it together with the context of the ongoing conversation. A team's rules for writing API endpoints are a typical case.

**Task content** is a set of step-by-step instructions for one specific action. Deployments, commits and code generation are the usual examples. With these actions, the user often prefers to start the skill directly by typing `/skill-name` instead of leaving the timing to Claude.

A short test separates the two. If the text tells Claude something it should know while working, it is reference content. If the text lists steps to carry out for a particular action, it is task content.